Tomasz copied a colleague's code for getting a bot into a Zoom meeting, and the line that supplies a token names a field that he can't find in his own copy of the library. He wonders which field he should use.

According to the Meeting SDK Linux guide in the partner-built Zoom plugin from Anthropic's knowledge-work-plugins repository, these join token fields vary by SDK version, so a developer should check whether each one exists. The guide leaves all three commented out, where `params` refers to `join_param.param.withoutloginuserJoin`:

```cpp
// params.app_privilege_token = obf_token;  // v5.15+
// params.onBehalfToken = obf_token;        // Some versions
// params.userZAK = zak_token;              // Alternative
```

Two kinds of token are involved. An OBF token goes into `app_privilege_token` in v5.15+ or into `onBehalfToken` in some versions. A ZAK token goes into `userZAK` as an alternative.